More than 300 customers, dozens of them Fortune 500 companies, rely on one platform to stop phishing and other social engineering attacks, according to an Anthropic case study. The buyers are CISO-led enterprise security teams in sectors that include financial services, healthcare, defense, tech and retail. The targets they need to protect are people and, to a growing degree, the AI agents that act for those people. The unified platform they use is Doppel.